**`modelPricing` in Claude Code**

`modelPricing` is a managed Claude Code setting, requiring v2.1.242 or later, that reports spend at the rates your organization pays rather than at list price. Set it when you have contracted rates, so the dollar figures developers see match your bill. You supply the rates yourself, since Claude Code doesn't read them from your contract or from the Claude Console. The key is unset by default, which means list price is reported unless a host application supplies a table.